# Questions and Answers: Testing Retrieval Alone in the Claude Cookbooks RAG Cookbook

**Can the retrieval system be tested without the rest of the pipeline?**
Yes. The Retrieval Augmented Generation (RAG) cookbook in Anthropic's claude-cookbooks repository includes a Promptfoo evaluation for retrieval in isolation. It is started from the `evaluation` directory with this command:

```
npx promptfoo@latest eval -c promptfooconfig_retrieval.yaml --output ../data/retrieval_results.json
```

**Which LLM provider does it use?**
It does not use a standard LLM provider. The cookbook's authors wrote custom Promptfoo providers, one for every retrieval method that appears in the tutorial notebook, `guide.ipynb`.

**What prompt is sent to those providers?**
The evaluation skips providing a new prompt each time. It merely passes the `{{query}}` through to each retrieval "provider" for evaluation.

**Where does the test data come from?**
It is the data already used in `guide.ipynb`, divided into `retrieval_dataset.csv` and `end_to_end_dataset.csv`.

**How is each row checked?**
Both datasets had a column called `__expected` added to them. With that column in place, Promptfoo runs assertions automatically for each row.

**How are the results viewed?**
At the end of the evaluation, results for every dataset row are printed in the terminal. Running `npx promptfoo@latest view` displays the outputs in the Promptfoo UI viewer. There is also the output file, which is JSON in the command above; Promptfoo supports many other formats for it.